A developer building a tutoring app for high school physics wants students to watch the model work through a problem line by line. She streams responses from Claude Opus 5.6 with `display` set to `"summarized"`, the value that puts a summary of Claude's reasoning in the `thinking` field. The summary shows up late, and she spends an afternoon hunting for a parameter that would make it appear sooner.

No such parameter exists. On Claude Opus 5.6 and Claude Sonnet 5.6, the summary for a `thinking` block is delivered once the reasoning in that block has finished, and nothing in the request can make it stream during the thinking. Her app should treat the summary as text that follows the reasoning. For live feedback, she can request thinking titles with `display: "titles"`, or stream the estimated token count, which is in beta.